**Requests that already reach the proxy by hostname**

Some outbound traffic from a Claude apps gateway arrives at the `HTTPS_PROXY` proxy as a hostname with no extra setting, and it behaves identically whether or not proxy-only egress (hostname forwarding without local resolution, v2.1.277 or later) is on. This group consists of Google group lookups and five upstream types: Microsoft Foundry, Google Cloud's Agent Platform, Claude Models on Google Cloud (Anthropic managed), Claude Platform on AWS, and Amazon Bedrock.